Jonas, an intern on a software team, has just added the team's Jira and Confluence integration to Claude Code and does not know what to do first or how to phrase a request.

The integration is the Atlassian MCP plugin, and using it takes two steps. The user first connects an Atlassian Cloud account and then gives prompts in natural language. The plugin's Claude marketplace listing offers example prompts that Jonas can try:

- "Create Jira tasks from these meeting notes"
- "Generate a weekly status report for the Engineering project and publish to Confluence"
- "Search our Confluence for documentation about the authentication system"
- "Convert this spec document into a backlog with an Epic and child tickets"

Since he is still learning the codebase, Jonas starts with the Confluence search about the authentication system.